**Comparison: Internal Tools With and Without Spring.new**

Spring.new lets business teams create applications by writing natural language prompts, with Claude on Google Cloud's Vertex AI doing the building. The table contrasts the traditional route with the results described in Anthropic's customer story on the company.

| Aspect | Traditional route | With Spring.new |
|---|---|---|
| Who builds the tool | Development teams, pulled from core product work | Business users, who can build production-ready tools independently |
| Effort on the projects organizations report | Three people working two months | 1-2 hours |
| Where a request goes | Into a backlog with dozens of other "urgent" requests | Into a prompt written by the business user |

On the traditional side, the typical requests are marketing dashboards, sales lead management systems and operations workflow automation. Most teams either go without or fall back on spreadsheet workarounds. CEO Amitay Gilboa described the gap in expectations: "Business teams want their tool by end of day, then R&D tells them it takes three months."

On the Spring.new side, the story's headline figures are 95-99% time savings on R&D projects and 200+ integrations to existing business systems. Claude connects the applications it builds to those systems, which include CRMs and project management platforms. The drop from two months to 1-2 hours is what organizations using the platform report.

Independence was not total in every case. An SVP of investor relations at a bank, with no prior coding experience, built a competitive sales system for his 20 sales representatives on his own up to 90% completion, and then needed minimal assistance with the final integrations.